A knowledge manager at a consultancy has three small questions: how are the skills shared company-wide doing, how is one skill faring whose capitalization he can't recall, and what does a particular consultant use?

Each maps to a `filter[]` dimension on the Claude API's Get Skill Usage endpoint, which requires a Claude Enterprise plan and an API key with the `read:analytics` scope. `share_status` takes `organization`, `private` or `public`. `skill_name` matches case-insensitively, so his memory of capitals doesn't matter. `user_id` takes a tagged user id of the form `user_...`, exactly as emitted in responses.

```
GET /v1/organizations/analytics/skills?filter[]=share_status:organization
GET /v1/organizations/analytics/skills?filter[]=skill_name:proposal-writer
```

For the consultant, he can run a request with `group_by[]=user_id` and copy the tagged id from those rows into `filter[]=user_id:user_...`.